Background workflows are how Claude in Chrome handles complex, multi-step work while you do something else. Claude keeps working even when you switch tabs, on the condition that Chrome stays open. If you enable notifications, you receive an alert when Claude requires permission or completes a task. Claude in Chrome is a Google Chrome extension available on Pro, Max, Ultra, Team, and Enterprise plans.